**Testing whether a Java backend holds a key or a token**

A backend with no credential of a given kind answered `null` in v2 of the Anthropic Java SDK for the Claude API. In v3, `AnthropicBackend` wraps both `apiKey()` and `authToken()` in `Optional<String>`, the shape that `apiKey()` on `AwsBackend` and `BedrockMantleBackend` had before.

```java
// v2
String apiKey = backend.apiKey();
if (apiKey != null) {}

// v3
Optional<String> apiKey = backend.apiKey();
if (apiKey.isPresent()) {}
```

Other getters that moved to `Optional` are `BedrockBackend.apiKey()`, `BedrockBackend.awsCredentialsProvider()`, `McpResourceFile.filename()`, `McpResourceFile.mimeType()`, `CredentialSource.detail()`, and `HttpRequest.body()`.